Ten minutes after deploying an edit that makes her invoicing app launchable in Claude, Fatima has reloaded the Artifacts page repeatedly and still sees nothing new.

She added an MCP App entry point, the mark on a remote connector's tool that lets Claude list the app on that page. After an entry point is added or edited, the change can take up to about two hours to appear, even after a page reload. To see it immediately, she refreshes the tools list:

1. Go to claude.ai/customize/connectors/yours and select the connector.
2. Open the three-dot menu and click **Refresh tools list**.

The refresh applies only to her own account. Her coworkers can still have to wait for the change to reach them.